Which action starts the record of Anthropic staff views? A film-subtitling firm needs the answer for three deployments, each on a different platform.

The record is Access Transparency. With Enterprise Frontier Safeguards (EFS) or Enterprise Data Controls (in beta on Claude Platform), these actions turn it on for a single workspace:

- **Turning on EFS for the workspace:** works on Claude Platform, Claude Models on Google Cloud (Anthropic managed) and Claude Platform on AWS.
- **Attaching a customer-managed key to the workspace:** works on the same three.
- **Turning off Anthropic Human Review**, in which a small Anthropic team reviews what automated safety monitoring finds: listed for Claude Platform and Claude Models on Google Cloud (Anthropic managed) only.

The firm's AWS workspace therefore has two triggers. On the Google Cloud and AWS offerings, using EFS is the only way to turn Anthropic Human Review off.